A long-time claude.ai user named Rafael, who edits technical manuals, downloaded his data export and ended up with three `.zip` files instead of one. He isn't sure whether to load them into Claude Desktop on third-party (3P) one after another.

The **Import from Claude** wizard wants them together. In step 1, **Chats**, Rafael clicks **Choose file…** and selects his export. When claude.ai delivers an export as a single `.zip` file, he picks that file. When it arrives as more than one `.zip` file, he downloads every one of them and selects them all in the same step. He then clicks **Continue**. The file option is turned off if his administrator has set `allowedOrganizationUuids` under `claudeAiImport`, which limits import to signing in to a listed claude.ai organization.